The `anthropic-workspace-id` header identifies the workspace in Anthropic's curl example for List Sessions on Claude Platform on AWS. Its value is read from the environment variable `ANTHROPIC_AWS_WORKSPACE_ID`:

```bash
-H "anthropic-workspace-id: $ANTHROPIC_AWS_WORKSPACE_ID"
```

List Sessions is the Claude API's beta endpoint for listing Managed Agents sessions, `GET /v1/sessions`. The endpoint's header list describes `anthropic-workspace-id` as an optional string, and the AWS example includes it.